**`tool_use` block: read three values, echo one back**

`tool_use` is the Claude API content block type that represents a tool call. It contains the tool's name, a unique `id`, and the structured `input`. Your code runs the tool, then copies the `id` into the `tool_use_id` field of the `tool_result` block that reports the outcome. The two values must match.

```python
# Python SDK; tool_use is the block found in response.content
print(f"Tool: {tool_use.name}")
print(f"Input: {tool_use.input}")
result_block = {
    "type": "tool_result",
    "tool_use_id": tool_use.id,
    "content": json.dumps(result),
}
```

In this snippet, `result` stands for whatever the tool produced.